A board-game rules helper written in C# worked fine until its developer switched one call from `client.Messages.*` to `client.Beta.Messages.*` to try a beta feature. The request object kept its class name, yet it no longer fits the call.

Anthropic's official C# SDK defines two classes named `MessageCreateParams`. The one in `Anthropic.Models.Messages` belongs to non-beta calls through `client.Messages.*`. The one in `Anthropic.Models.Beta.Messages` belongs to beta-endpoint calls through `client.Beta.Messages.*`. The client path being called decides which class to build, so the rules helper's changed call needs the beta one.

Because this file now makes both kinds of call, C# aliases keep the two apart:

```csharp
// for client.Messages.*
using StandardParams = Anthropic.Models.Messages.MessageCreateParams;
// for client.Beta.Messages.*
using BetaParams = Anthropic.Models.Beta.Messages.MessageCreateParams;
```